A podcast transcript summarizer lets its users pick among several Claude models. Its developer keeps a hand-typed table in a config file that records how much text each model accepts and how long its answers can be. For Claude Sonnet 5.6 (`claude-sonnet-5-6`) he typed a context window of 1M tokens and a max output of 128K tokens. Each new model means another round of copying numbers, with a chance of a typo every time.

The Models API on Claude Platform fits this job, because it lets a program query a model's limits and capabilities from code. The summarizer can ask for that information instead of depending on figures that someone transcribed.

He can start from the Models API reference at https://platform.claude.com/docs/en/api/models/list, then have the model picker draw on the query results in place of the hand-kept table.